Custom styles and personal preferences belong to a Claude user's profile information, and Claude can access them even in a conversation that won't be saved to chat history or memory. A user who has set up a custom style doesn't lose Claude's access to it by clicking the ghost icon. That icon starts an incognito chat, in which profile information is still within Claude's reach.